**Storing conversations for a physics tutor**

A developer builds a physics tutoring site where students talk with Claude over many turns. The site shows replies live as they arrive and saves each conversation. To keep its database simple, it stores only the words shown on screen and rebuilds history from them.

That design overlooks how thinking blocks work in the Claude API. Thinking blocks involve summaries and signatures, they can be streamed, and they can be sent back to the API in later requests. A store of on-screen words alone has no place for a signature.

Two parts of the site need attention. The streaming handler should recognize thinking blocks as they arrive. The conversation store should save those blocks with their signatures, so that the site has them available when it sends thinking blocks back in a later request.